**Glossary of safety controls in the Anthropic Terraform provider**

These terms describe ways to limit exposure and accidents when managing Claude Managed Agents with the provider, which is in beta.

**Write-only argument.** An argument meant for a secret, with a name ending in `_wo`. Write-only secrets require Terraform 1.11 or later. The exact argument names appear on each resource's Terraform Registry page.

**Ephemeral variable.** The variable that feeds a write-only argument. It is declared with `ephemeral = true`:

```hcl
variable "secret_value" {
  type      = string
  ephemeral = true
}
```

**`_wo_version`.** The companion argument that is set alongside each `_wo` argument. Changing it is how a new secret value gets sent.

**Protected backend.** Encrypted, access-controlled storage for Terraform state. It is needed because an agent's system prompt, the content of memories and any inline skill files are all readable as plain text in state.

**`deletion_protection`.** A setting, enabled by default on the types that have it, under which a destroy or a replacement fails. Not all types have it. Getting past it takes one apply to turn it off and a second to carry out the removal or replacement.

**Per-tool `configs`.** A list inside an agent's `agent_toolset_20260401` entry that switches off individual tools. The tool's name is the key of each item. This fragment of an `anthropic_beta_agent` disables web fetching and web search:

```hcl
tools = [{
  agent_toolset_20260401 = {
    configs = [
      { web_fetch = { enabled = false } },
      { web_search = { enabled = false } },
    ]
  }
}]
```